Low effort failed and medium effort barely passed when one new-generation Claude tier was probed on a measured frontier-hard eval. The medium setting beat the quality floor by one point, a gap within the eval's sampling noise. Accepting such a pass is risky because a lucky result sets the cost benchmark and can prune the true winner. The model × effort walk therefore runs the configuration a second time before it becomes the incumbent, under the rule that promotion needs n >= 2 near the floor.